`admit`, in the openshell-policy design in anthropics/claude-quickstarts, handles a session creator who turns web tools or MCP servers on for a single Claude Managed Agents session. It reads the resolved agent and refuses. Its reach has a limit in time: a change made after a work item, a piece of session work claimed by the sandbox host, was admitted is not caught until the next work item.